**Sending, listing and streaming a Managed Agents session's events**

To send events to a session in the Claude Managed Agents beta Sessions API, make a `POST` request to `/v1/sessions/{session_id}/events`, the operation named Send Events. To list the session's events, call `GET /v1/sessions/{session_id}/events`, which is List Events. To receive them as a stream, call `GET /v1/sessions/{session_id}/events/stream`, the operation known as Stream Events. In every case `{session_id}` identifies the session.